When `/autocompact` in Claude Code reports an override and declines to save a new size, an environment variable is controlling the compaction threshold. That variable, `CLAUDE_CODE_AUTO_COMPACT_WINDOW`, is intended for scripts and cloud environments and holds a token count like `200000`. It outranks the command, the `--autocompact` launch flag and the `autoCompactWindow` settings key. The exception is a value that isn't a usable size, which Claude Code ignores.